**Q: How should I budget `max_tokens` for a lengthy generated table on Claude Fable 5.1 at `xhigh`?**

Budget for two things, thinking and reply. On Claude Fable 5.1, any reasoning or drafting done before the reply counts toward the same `max_tokens` limit as the reply itself. If the limit is reached before the reply is finished, you receive a cut-off response. This matters at `xhigh` and especially `max` effort, where the model can think for longer before writing and might draft much of a long deliverable in its thinking. A value matched only to the table's expected length leaves that thinking unaccounted for, so set `max_tokens` with room for both. Running the request at `high`, the recommended starting effort, is the simpler route unless you've measured better quality at `xhigh`.